**A pairing session: which ID goes where in Claude Managed Agents (Java SDK)**

Priya had two variables in scope, `agent` and `session`, and asked Tomás which one the cleanup code needed.

"What are you cleaning up?" he asked.

"The agent, meaning the stored definition with the model, prompt and tools. We've finished with it."

"Then stay under `client.beta().agents()`. The lifecycle calls are there, `update`, `versions().list` and `archive`, and each of them takes the agent ID." He typed:

```java
var archived = client.beta().agents().archive(agent.id());
System.out.println("Archived at: " + archived.archivedAt().orElseThrow());
```

Priya pointed at the second line. "Why the `orElseThrow()`?"

"The archive call returns an object, and its `archivedAt()` holds the time of archiving. That value is optional in the Java SDK, so you unwrap it before you print it."

"And if I only wanted to tell a running session something?"

"That's a different branch with a different ID. Messages go under `client.beta().sessions().events()`. You call `send`, pass `session.id()` first and an `EventSendParams` second, and the user message rides inside it as an event."

```java
client.beta().sessions().events().send(session.id(), EventSendParams.builder()
    .addEvent(BetaManagedAgentsUserMessageEventParams.builder()
        .addTextContent("Summarize the repo README")
        .build())
    .build());
```

She started to paste it in, and Tomás added one condition. "Have the session's event stream open before that call runs. It carries only the events that occur after it opens."